**I'm new to the Claude API. Do I have to switch something on to summarize old turns while keeping the latest ones untouched?**

Yes, you need a beta header. The feature is called keep-tail compaction. It is in beta on the Messages API, works on select models, and requires `compact-2026-09-04`. Include the header on the compaction request and on the request that continues from the summary. In the Python SDK, pass it through `betas`:

```python
summary = client.beta.messages.create(
    model="claude-opus-5-6",
    max_tokens=16000,
    betas=["compact-2026-09-04"],
    messages=older,
    compaction={"type": "summarize"},
)
```

Here `client` is `anthropic.Anthropic()`, and `older` holds only the messages you want summarized. Claude Opus 5.6, used above, is supported on the Claude API.